Nadia contributes to an open-source mapping library through her own fork on GitHub. She started a Claude Code cloud session from Slack with the fork attached. Now she wants Claude to compare her branch with the original project, which belongs to a different GitHub organization. Her first thought is to copy the original's files into her fork.

Copying is unnecessary. Claude Code 2.1.282, released September 24, 2026, added a capability for cloud sessions: attaching a repository from a different GitHub owner to a running session that already has a repository. A fork's upstream, meaning the project the fork was made from, is exactly such a case. Sessions started from Slack were included. Nadia attaches the upstream repository to the session she has running, next to her fork, and continues there.